# Tool contracts and data sources in the Claude Agent SDK workshop (Python)

The Claude Agent SDK workshop (anthropics/agent-sdk-workshop) ships only mock tools: each one reads static JSON instead of calling a live service. Any of them can be converted to a real integration, because a tool's contract is separate from its implementation.

The contract has three parts, all passed to the `@tool` decorator: a name, a description and an input schema. The decorated function is `async`, takes a dict of arguments and returns a dict. In this mock, `_load` reads a JSON file and `_text_result` is the workshop helper that returns text as the tool's result:

```python
@tool(
    "search_knowledge_base",
    "Search the internal knowledge base for articles matching a query.",
    {"query": str},
)
async def search_knowledge_base(args: dict) -> dict:
    kb = _load("knowledge_base.json")
    query = args.get("query", "").lower()
    matches = [a for a in kb if query in a.get("title", "").lower()]
    return _text_result(f"Found {len(matches)} article(s): ...")
```

Nothing in the name, description or schema tells the model whether the body opens a file or sends a request. A real version therefore keeps the decorator and signature untouched and, with `httpx` and `os` imported, replaces only the body:

```python
    query = args.get("query", "")
    async with httpx.AsyncClient() as client:
        resp = await client.get(
            "https://your-kb.example.com/api/search",
            params={"q": query},
            headers={"Authorization": f"Bearer {os.environ['KB_API_KEY']}"},
        )
        results = resp.json()
    return _text_result(format_results(results))
```

Title matching against `knowledge_base.json` has given way to a GET request that sends the query as the parameter `q` and a bearer token read from the environment variable `KB_API_KEY`. The URL is a placeholder for your own service, and `format_results` stands for the code that turns the response into text. The agent behaves as it did before; only the source of its data has changed.